**User profile prerequisites for Amazon Bedrock**

User profiles for Amazon Bedrock, which attribute Claude requests to end customers, are created outside Bedrock. The place to create them is an organization on the Claude API, with Claude Platform on AWS available as an alternative. Before an AWS account sends user profile IDs to Amazon Bedrock, it has to be linked to whichever organization creates the profiles. This applies to each such account individually.